A freshly made Claude Tag Bundle gives Claude no access at all and has no attachment to anything. This holds even though a Bundle exists to name a set of connectors, Plugins, repositories, credentials, and domains for use in a Slack channel or workspace. The request that produces this unattached Bundle is a `POST` to `/v1/organizations/claude_tag/bundles`, the beta endpoint of the Claude Tag API called Create Bundle.